A new hire inherits a museum exhibit-layout agent that runs on Claude Haiku 4.5 and can ask a stronger model for guidance. It asks rarely, so she plans to inject a message after the first turn telling it to get advice before committing.

She should read the system prompt first. The agent uses the advisor tool, a beta Messages API feature (header `advisor-tool-2026-03-01`) in which an executor model consults a higher-intelligence advisor model, and her planned message is the mid-conversation nudge. The prompt turns out to contain "reserve the advisor for genuine uncertainty." That is restraint language: it tells the executor to call sparingly, while the nudge pushes it to call now. The two instructions conflict, so whenever the system prompt already carries such wording, the nudge should be skipped entirely. As long as that line stays in the museum agent's prompt, she leaves the reminder out of the loop.